At a craft brewery, an agent reads tank temperatures freely but needs the head brewer's approval to dump a batch. Both actions are the brewery's own Python functions. The developer wants to know exactly when each may begin.

In a Claude Managed Agents session created with async tools, these are custom tools, and `evaluated_permission` on the `agent.custom_tool_use` event decides. With `allow`, the event itself is the start signal. With `ask`, the client allows or denies the call, and an allowed tool starts only when the server echoes that confirmation. A `deny` call is never run.

```python
if event.type == "agent.custom_tool_use":
    if event.evaluated_permission == "allow":
        start(event)                  # your code: runs the tool in the background
    elif event.evaluated_permission == "ask":
        asked[event.id] = event
        request_approval(event)       # your code: adds allowed IDs to approved, sends the confirmation
elif event.type == "user.tool_confirmation":
    if event.tool_use_id in asked and event.tool_use_id in approved:
        start(asked.pop(event.tool_use_id))
```

The brewer's pending approval holds only the dump call, not the agent.